**Q: I signed in to Claude Code and it printed "Make this change again later" about my .claude.json file. Did my login work or not?**

Your sign-in applies to the current session, but it wasn't written to disk. Claude Code prints this notice on stderr when a change to `~/.claude.json` couldn't be saved to that file:

```text
Make this change again later: /home/user/.claude.json could not be updated, so it applies to this session only.
```

A sign-in is one kind of change that can trigger it, and an answer to a trust prompt is another. To make the change stick, repeat it in a later session. For a sign-in, that means running `/login` again. For a trust prompt, it means giving your answer again.